**Can I pick an AWS managed policy that applies to just one of my workspaces on Claude Platform on AWS?**

None of them is scoped that way. AWS provides five managed IAM policies for the platform, and every one applies to `Resource: "*"`:

1. `AnthropicFullAccess`
2. `AnthropicReadOnlyAccess`
3. `AnthropicInferenceAccess`
4. `AnthropicLimitedAccess`
5. `AnthropicSelfHostedEnvironmentAccess`

They differ in which actions they grant. `AnthropicFullAccess` is the broadest, allowing `aws-external-anthropic:*`, meaning every action under the service's IAM prefix. To restrict a principal to one workspace, write a custom policy whose `Resource` is that workspace's ARN, in the form `arn:aws:aws-external-anthropic:{region}:{account-id}:workspace/{workspace-id}`.